# Troubleshooting: dictating to Claude and getting useful replies

These entries draw on the Claude Academy course AI Fluency for Scientists (beta), in particular its lesson "Try speaking out loud."

**I can't find the microphone button.**
Ask Claude how to turn on dictation. Dictation is the feature that converts your speech into text.

**I finished speaking, but Claude has not answered.**
Clicking the microphone button places your spoken words as text in the message box. Sending is a separate step: press Enter, then read what Claude says.

**The problem is too tangled to write down.**
Talk it through out loud, and ask Claude to play back what it heard. Speaking suits moments when you want to unload your thoughts quickly or reason aloud as you would with a colleague, and the course's exercise has you do it without tidying your thoughts first.

**I'm not sure Claude understood what I said.**
Verify it. Spoken messages are messier than typed ones, so the course's advice is to check what Claude did with your words. A playback request gives you a restatement to hold against what you intended.

**The answers could have been written for anyone.**
The course teaches that AIs tend to answer generically unless they have context about your work. Its section "Give AI the context and goals it needs" shows what an AI has to know in order to help, and how to make that context last from one session to the next. The aim is an AI that already knows your research, your methods and your goals.